`list` and `retrieve`, both under `client.organization.users` in the Anthropic Python SDK, are the two ways to read Claude Enterprise members through the Admin API. The first calls `GET /v1/organizations/users` and yields members with the most recently added at the top. The second takes a known member ID and returns just that person. Either works with a key that has `read:members`.

```python
import anthropic

client = anthropic.Anthropic()

for user in client.organization.users.list(limit=20):
    print(user.id, user.email)

one = client.organization.users.retrieve("user_01AbCdEfGhIjKlMnOpQrSt")
print(one.role)
```